Back from a long holiday, Thandeka reruns the cURL commands she uses to test prompts for a pottery-class booking assistant. This time the terminal prints a warning that the token couldn't be renewed.

Her commands rely on CLI sign-in, where the `ant` tool stores a short-lived access token for the Claude API, and each request includes:

```bash
-H "Authorization: Bearer $(ant auth print-credentials --access-token)"
```

Normally she never thinks about expiry. Each time `ant auth print-credentials` runs, it first renews a token that has expired or is close to expiring, which is why the command sits inside every request and needs no refresh logic of her own. The warning marks the exception: renewal failed, and the fix is to sign in again.

```bash
ant auth login
```

Once the browser sign-in finishes, she reruns the same cURL commands unchanged.